# Decision guide: what to put in a Claude API `tool_result`

After your code runs a tool that Claude requested, it reports the output in the `content` field of a `tool_result` block. The right form depends on what the tool produced.

| Tool output | Form of `content` |
|---|---|
| A short value | A string, such as `"15 degrees"` |
| Nothing to report | No `content`; the block has only `type` and `tool_use_id` |
| A picture, with or without text | A list with an `image` block and optionally `text` |
| A document | A list with a `document` block |
| Search results | A list with `search_result` blocks |

A list can combine types. This `content` value pairs a reading with a base64-encoded JPEG:

```json
[
  { "type": "text", "text": "15 degrees" },
  {
    "type": "image",
    "source": { "type": "base64", "media_type": "image/jpeg", "data": "/9j/4AAQSkZJRg..." }
  }
]
```

**When the call came from computer use or browser use.** The choices narrow for members of these toolsets. Their results accept `text` and `image` blocks only, so `document` and `search_result` are out. A browser use result can include one `browser_state` block as well, and that block is the whole result for the tab-management members.

**When the output came from outside your control.** Webpages, inbound email, user uploads and third-party APIs all fall in this group. Someone able to influence that material might plant instructions that try to redirect Claude, an attack called indirect prompt injection. Regard such output as untrusted and leave it inside the `tool_result` block. Do not move it into the `system` prompt or into a plain user `text` block.